Every round of tool use adds to what a long task consumes, and the total can become significant. A graceful way to finish such a task on the Claude Messages API is to count how often the conversation gets summarized, treat the count as an estimate of cumulative usage, and wind down when a total token budget is met. The counter lives in client code. The API side is threshold compaction (beta header `compact-2026-01-12`) with `pause_after_compaction` enabled.